**Since AWS takes over billing on Claude Platform on AWS, I figure spend caps move to AWS too and our old Claude API charges merge into the same bill. Right?**

Only the first part holds. Billing for Claude Platform on AWS does go through AWS Marketplace, and usage there is charged in Claude Consumption Units rather than prepaid credits.

Spend limits don't move to AWS: you set them in the Claude Console. The charges don't merge either. While you transition, billing stays separate, and your existing Anthropic organization keeps its current billing. If both organizations serve traffic for a while, expect each one's usage to be billed in its own way.